Shell profiles at an e-learning quiz company load an API key automatically for everyday Claude experiments. A Go developer there adds an admin token to the same session, then runs her bucket-linking program, assuming the newer variable takes over.

It works the other way. When `ANTHROPIC_AUTH_TOKEN` and `ANTHROPIC_API_KEY` are both set, the Anthropic Go SDK sends the API key, and so do the other SDKs and the `ant` CLI. Her program sets up customer-owned storage for Enterprise Frontier Safeguards (EFS, in beta), the feature that keeps Sealed Safety Data in the company's own bucket, and those Admin API requests need an access token with the `org:admin` scope from an account with the admin role.

Removing the key from the session lets the token through:

```bash
unset ANTHROPIC_API_KEY
export ANTHROPIC_AUTH_TOKEN="your-access-token"
```